A lone backend engineer at a nonprofit is asked to add an AI helper to the team's chat workspace. He expects the tedious part to be remembering which conversation each answer belongs to, and he would rather not run a database just for that.

He doesn't have to with the Slack × Claude Managed Agents quickstart (`managed-agents/slack` in anthropics/claude-quickstarts). Its bridge, the server that sits between Slack and an agent Anthropic runs, is stateless. The only routing state is the `metadata` on the agent's server-side session, which holds two values: `slack_channel` and `slack_thread_ts`.

The bridge attaches that metadata when it calls `sessions.create`. When the session goes idle, it calls `sessions.retrieve`, reads the metadata back and posts the reply with `chat.postMessage`. Because the session itself carries the destination, there is no database and no mapping table.